**Repository hooks stay idle in Slack sessions**

A team whose repository defines hooks in `.claude/settings.json` won't see them run when `@Claude` works on that repository from Slack. Instructions and skills do carry over: after the clone completes, the session picks up `CLAUDE.md` and `.claude/CLAUDE.md`, the rule files matching `.claude/rules/*.md`, and the skills under `.claude/skills/`. This split, with instruction files and skills loaded and hooks not run, is how Claude Tag treats a repository's Claude Code configuration.